**Which threads carry an async Claude stream in Java, and how to swap them per call**

The current thread stays free during asynchronous streaming because each Anthropic Java SDK client owns a dedicated cached thread pool `Executor` for that work. That pool is the default, and it can be replaced for a single Claude API request. If one stream should use, say, a fixed pool of 4 threads, supply your own executor as the second argument of `subscribe()`.

```java
// params is a MessageCreateParams
client.async().messages().createStreaming(params)
    .subscribe(chunk -> IO.println(chunk), Executors.newFixedThreadPool(4));
```